**`external_id` and `session_name`**

`external_id` and `session_name` are the two optional keys of the `assume_role` block on a Claude apps gateway Amazon Bedrock upstream (Claude Code v2.1.281 or later). The gateway sends `external_id` as the external ID on every `sts:AssumeRole` call. Set it when the role's trust policy requires one, and quote it if it's all digits. `session_name` takes `email` or `sub` and gives each developer their own session. Left unset, every request uses one session named `claude-apps-gateway`.

```yaml
    assume_role:
      role_arn: arn:aws:iam::222222222222:role/claude-gateway-bedrock
      external_id: ${BEDROCK_ROLE_EXTERNAL_ID}
      session_name: email   # or sub
```